A missing `Co-authored-by:` trailer on session commits from a Claude Code self-hosted runner started with `--configure-git` can have two configuration causes. Either `CCR_SESSION_ACCOUNT_EMAIL`, the variable the session creator's trailer is built from, is unset, or the image defines its own hooks path on a runner not using Anthropic-managed git. In the second case your setting stays, the runner's hooks aren't installed, and a `[runner:git]` warning is printed. Normally the trailer is added by `commit-msg` and `prepare-commit-msg` hooks in a runner-managed directory, which the flag wires in through `core.hooksPath`. Self-hosted environments are a public beta for Team and Enterprise plans.